**Q: I'm drafting a tier worksheet with the `k12-lesson-differentiation` skill and I have two supports for Task 2, a hint and a sentence starter. Can I put one above the task and one below it?**

A: You can't, because the skill sets a strict block order for tier documents in `differentiation.json`. For each task N there is at most one scaffold block, and then the task itself, pulled through its `shared` key. Multiple supports are merged into one labeled block, so a worksheet never has two "Before Task N" blocks. Your hint and sentence starter therefore go together in a single block directly above Task 2. A scaffold must never appear after its target task, and nothing may sit between a scaffold and its task.